**`Skills.Versions.New` and `Skills.Versions.List` (Anthropic Go SDK, beta)**

`client.Beta.Skills.Versions.New` adds a version to a skill with POST /v1/skills/{skill_id}/versions and returns `*anthropic.BetaSkillVersion`. `client.Beta.Skills.Versions.List` uses GET on the identical path and returns a cursor page of `anthropic.BetaSkillVersion` values. In the Anthropic Go SDK, both beta methods take the `skillID` string right after the context.

```go
client.Beta.Skills.Versions.New(ctx context.Context, skillID string, params anthropic.BetaSkillVersionNewParams) (*anthropic.BetaSkillVersion, error)
client.Beta.Skills.Versions.List(ctx context.Context, skillID string, params anthropic.BetaSkillVersionListParams) (*pagination.PageCursor[anthropic.BetaSkillVersion], error)
```